The choose-zoom-approach skill in the partner-built Zoom plugin for Claude states a preference for one hybrid architecture, written as `rest-api + zoom-mcp`. That combination pairs the Zoom REST API with Zoom MCP. The preference has a condition: it applies when the user needs both stable system actions and AI-driven discovery. The rule is listed among the skill's guardrails.